A risk detection check on a self-hosted Claude Managed Agents server may cover fewer sessions than expected. Possible reasons are a session that is too large, a limit that the check reached, or, when the shortfall keeps growing, lost access to the model. The page won't tell you which sessions were missed; it shows a tally like **Last checked 6 of 9 sessions**. To identify them, search the server log for `session left out`, `session not reviewed`, `no usable reply`, and `call failed`.